A freelance programmer is preparing a notebook for others to copy, and he wonders where readers should put their API key. The cookbook-audit style guide in the anthropics/claude-cookbooks repository prefers `dotenv`. The key goes in a `.env` file as `ANTHROPIC_API_KEY=your_key_here`, and the notebook loads it before creating the client:

```python
import anthropic
from dotenv import load_dotenv

load_dotenv()

client = anthropic.Anthropic()
```

The guide's good example marks the dotenv call with the comment "Teaches good habits". It says the opposite of assigning the key in code, as in `os.environ["ANTHROPIC_API_KEY"] = "YOUR_ANTHROPIC_API_KEY"`, which it labels "Teaches bad habits". It also calls passing `api_key=os.getenv('ANTHROPIC_API_KEY')` to the client redundant. The programmer deletes both patterns from his draft, adds `python-dotenv` to his install line as the guide's template does, and tells readers what their `.env` file should contain.